**The `anthropic` gem from git or a local clone**

The Anthropic SDK for Ruby, published as the `anthropic` gem, can be used from source in two ways described in the CONTRIBUTING.md of anthropics/anthropic-sdk-ruby. One is to install it via git in a `Gemfile`:

```ruby
gem "anthropic", git: "https://github.com/anthropics/anthropic-sdk-ruby"
```

The alternative is to clone the repository and reference that local copy by path:

```bash
$ git clone -- 'https://github.com/anthropics/anthropic-sdk-ruby' '<path-to-repo>'
```

```ruby
gem "anthropic", path: "<path-to-repo>"
```